**Knowing when a subscriber has left**

Owen's MCP server streams delivery-truck updates to dispatch agents, and he wants to shut down each upstream feed once its subscriber is gone. In testing, cleanup runs promptly for some clients, while others vanish without any message at all.

The difference is the delivery mode. The non-normative SDK guidance of SEP-3415, the MCP Events extension (Final, created 2026-10-05), describes when `on_unsubscribe`, the teardown hook, fires:

- **Push** (`events/stream`, a long-lived request): when the stream closes.
- **Webhook** (the server POSTs to a callback URL): when `events/unsubscribe` is called or the subscription's TTL lapses.
- **Poll** (`events/poll`): there is no explicit end-of-life signal. The client simply stops calling, and the server never sees a goodbye.

Owen's silent clients were polling. For those, the SDK treats the subscription as a lease and fires `on_unsubscribe` when the lease expires without being renewed.